Priya runs a small skincare shop and wants a 45-second ad built from three generated clips. Her worry is that the presenter will sound like three different women. She works through Claude Code with the QuickDesign skill from the anthropics/claude-plugins-community repository.

The skill's voice-continuity reference tells Claude how to keep one voice across a multi-segment UGC (user-generated content) video: use the native `audio_urls` reference parameter of Seedance 2.0 R2V, the reference-to-video model. In the QuickDesign CLI that parameter is the `--reference-audio` flag. Segment 1 is generated with its own audio, that audio is extracted, and later segments receive it as a voice reference. The reference rules out chaining text-to-speech (TTS), voice cloning and lipsync for this job, calling it the wrong tool, about twice as costly, and prone to shrinking segments unpredictably.